Administrators who have read about the removal of Office Telemetry Dashboard from Microsoft 365 Apps for enterprise still have a record of add-in CPU and runtime error events to consult when Claude for M365 has problems. Only the dashboard lost support. The tool that stays, and that records events once `EnableLogging` is on, is named in Microsoft Learn's statement: "Office Telemetry Log isn't being removed and is still available on client devices running Windows."